**Reading and answering Claude's tool calls in Rust**

*Claude asked to use my `get_weather` tool. How do I find the calls in the reply, get the arguments into my struct, and package an answer? I'm on the Anthropic Rust SDK.*

Three methods cover it in the Anthropic Rust SDK (beta). `reply.tool_uses()` iterates over the tool calls in a reply. On each one, `call.parse_input()?` turns the input into your Rust type, and `call.result(...)` constructs the result belonging to that call.

```rust
#[derive(serde::Deserialize, schemars::JsonSchema)]
struct GetWeather {
    /// The city to look up
    city: String,
}

let results = reply
    .tool_uses()
    .map(|call| {
        let GetWeather { city } = call.parse_input()?;
        Ok(call.result(format!("It's sunny in {city}")))
    })
    .collect::<anthropic::Result<Vec<_>>>()?;
```

Replace the fixed weather string with your real lookup. The results go back to Claude wrapped in `MessageParam::user(results)`.